**From typing `@` to a prompt that includes the file**

Suppose a user types `@` in a chat prompt and sees a list of files such as `deposition.md` and `spec.md`. They pick one and send the message, and the file's content is added to the prompt that goes to Claude. Two operations sit behind this: getting the names of all documents for autocomplete, and fetching the mentioned document's contents. Each is a data fetch, so a Model Context Protocol (MCP) server can provide them as two resources, at URIs like `docs://documents` and `docs://documents/{doc_id}`.